The `--dry-run` flag of `drop_block_probe.py`, the script that replays captured Claude API requests to test preserved thinking, validates the capture, prints the plan and sends nothing. Its output includes the number of thinking blocks the probe will replay. Counting the `thinking` blocks in the captured assistant turns belongs before any replay, since the check needs them to verify anything.

```text
python3 drop_block_probe.py captures/ --dry-run
```